A paralegal at a furniture retailer is assembling a customer's data file. The support tickets mention other people, and the attorney has approved leaving out one category entirely. He asks whether the letter should mention these gaps.

It should. In Anthropic's claude-for-legal repository, the privacy-legal plugin's dsar-response skill has an access-request response template with a section for omissions in a Data Subject Access Request response:

```markdown
**Data we did not include:**
- [Category] — [exemption and reason, e.g., "internal security logs — disclosure
  would compromise security measures"]
- [Data about other individuals has been redacted from support correspondence]
```

Each withheld category appears with the exemption claimed (the legal basis for holding it back) and the reason. A separate line notes where data about other individuals has been redacted from support correspondence. The skill only proposes exemptions, and each one requires attorney review before it is asserted.